**Custom IDs in `models` for a model only one team has**

`models`, the admin-curated model list in the Claude apps gateway's `gateway.yaml`, can offer a model that exists on only one team's upstream. List the model under a custom ID, one that is not a built-in Claude model ID, and map it to that upstream alone. Watch for the built-in ID: if the gateway offers that as well, other developers can start on it by default and their requests can fail. Team upstreams use `groups`, which requires Claude Code v2.1.314 or later on every replica.